**Q: I'm new to this. We run a couple of different cell counters and I'd like to get the data into Allotrope format. Which ones does the instrument-data-to-allotrope skill support natively?**

Five cell counting entries have native parsers in the allotropy library, according to the reference for this skill, which is part of the Bio-Research plugin in Anthropic's knowledge-work-plugins repository. Each comes with a `Vendor` enum value, the name that identifies the instrument in allotropy code, and its file types:

- Beckman Coulter Vi-CELL BLU: `BECKMAN_VI_CELL_BLU`, .csv
- Beckman Coulter Vi-CELL XR: `BECKMAN_VI_CELL_XR`, .txt, .xls, .xlsx
- ChemoMetec NucleoView NC-200: `CHEMOMETEC_NUCLEOVIEW`, .xlsx
- ChemoMetec NC-View: `CHEMOMETEC_NC_VIEW`, .xlsx
- Revvity Matrix: `REVVITY_MATRIX`, .csv

The two Vi-CELL models use separate enum values and different file types.